When a user of the Lusha plugin tells Claude "find [name]'s phone number", "look up [name]" or "get me the contact info for [person]", the request concerns a single individual. The result wanted is that person's verified phone numbers, their email and context about their company. Among the six components included in the Lusha plugin, the one meant for this lookup is `enrich-contact`.